**"This has too many miracles"**

The risk assessment skill in Anthropic's Bio-Research plugin allows that a research project may not be worth pursuing. It holds that sometimes the honest answer is "This has too many miracles", meaning that the project needs too many unlikely assumptions to come true. The skill attaches this verdict to the option of picking a different project and says it is valuable to know before investing years.